The `daily-production-report` skill in the Claude for Manufacturing plugin delivers its morning production report as a page saved to `report-output/`. Its reply in the conversation is a summary of about 150 words that names the page. When the skill is run alone, it never publishes, and it ends with the placement line "save it over yesterday's".